Legacy ZDR, short for legacy zero data retention, can be obtained for Claude in Microsoft Foundry under either hosting option, Hosted on Azure or Hosted on Anthropic. Three conditions limit it: the customer must be eligible, the customer must request it, and Anthropic must approve the request. The request can go through the customer's Anthropic account team or through the customer's Microsoft seller.